Lucía, a technical writer, added two lines to the file that sets who reviews her team's documentation changes. Her editor inserts a tab when she indents. Soon the check on her pull request said "this is not YAML" and named a line number.

The message is from Claude Approvals, the check on GitHub pull requests that reports who still has to approve, and it means that the policy file was refused. The place to look is near the line that the message names. Three culprits are worth hunting there: a quote that doesn't close, a bracket that doesn't close, and a tab. Indentation in the policy file uses spaces.

Lucía replaces her tabs with spaces, confirms that each quote and bracket nearby has its closing partner, and pushes the fix. Leaving the error in place isn't workable, because one refusal makes the whole policy file unusable.